A ticket lands in Tomás's queue with one line from an engineer: "can we ship this?" Tomás is the only lawyer at a small scheduling-software company, and he wants a legal review started from that ticket.

With the product-legal plugin from Anthropic's claude-for-legal repository, he calls the launch-review skill and passes it the ticket ID:

```
/product-legal:launch-review PROJ-1234
```

The argument can be any of three things: a PRD file (the product requirements document), a Drive link, or a tracker ticket ID. The skill's description lists the requests it is meant for: "review this launch", "legal review for [feature]", "can we ship this" and "what are the legal issues with [product]". It also applies when someone references a launch tracker ticket or PRD that needs a category-by-category review memo. The engineer's question matches one of those phrases word for word.